Halfway through a refactoring task, Devon's Claude Code session simply ended. His team runs cloud sessions on its own infrastructure through a self-hosted environment, a public beta for Team and Enterprise plans, and the administrator had given the runner's container a small memory ceiling.

Memory is a plausible cause: when a container reaches its memory limit, the kernel kills processes inside it, and that can end a session mid-task. The suggested starting point for one session is a memory request of 4 GiB and a memory limit of 4 GiB, expressed as Kubernetes requests and limits or the platform's equivalent. That amount meets the 4 GB minimum in Claude Code's system requirements. The two numbers should stay equal so the scheduler accounts for the container's full memory. The 4 GiB figure is a starting value rather than a requirement.